# Design note: a transcript viewer for Managed Agents sessions on Claude Platform on AWS

**Goal.** Print the conversation in a Claude Managed Agents (beta) session as alternating user and agent lines, using the List Events endpoint, `GET /v1/sessions/{session_id}/events`.

**Event types used.** The viewer needs two of the endpoint's event types. A `user.message` event records what the user sent. It has an `id` such as `sevt_011CZkZGPp1iBcp4kaQSihUm`, a `processed_at` timestamp such as `"2026-03-15T10:00:00Z"`, its `type`, and a `content` array of blocks like `{"type": "text", "text": "Where is my order #1234?"}`. An `agent.message` event records the agent's reply and has those same fields, with text blocks like `{"type": "text", "text": "Let me look up order #1234 for you."}`.

**Decision 1: one renderer.** Since both events share a shape, a single routine handles them. It labels the line with `type` and loops over `content`, which is an array rather than a string.

**Decision 2: AWS credentials.** The sessions run on Claude Platform on AWS, where the request is signed with AWS SigV4 instead of carrying an Anthropic API key. The signing service name is `aws-external-anthropic`. The viewer needs an access key ID, a secret access key and a session token.

```bash
curl https://aws-external-anthropic.$AWS_REGION.api.aws/v1/sessions/$SESSION_ID/events \
    -H 'anthropic-version: 2026-10-21' \
    -H 'anthropic-beta: managed-agents-2026-04-01' \
    --aws-sigv4 "aws:amz:$AWS_REGION:aws-external-anthropic" \
    --user "$AWS_ACCESS_KEY_ID:$AWS_SECRET_ACCESS_KEY" \
    -H "x-amz-security-token: $AWS_SESSION_TOKEN" \
    -H "anthropic-workspace-id: $ANTHROPIC_AWS_WORKSPACE_ID" \
  | jq -r '.data[]
      | select(.type == "user.message" or .type == "agent.message")
      | . as $e | .content[] | select(.type == "text")
      | "\($e.processed_at) \($e.type): \(.text)"'
```

**Known limit.** This command prints one page of results. Longer sessions require following the `next_page` cursor.